`Anthropic::Client.new(timeout: ...)` and `request_options: {timeout: ...}` are the two places where the Anthropic Ruby SDK accepts a time limit, given in seconds. The constructor form becomes the default for every request made through that client. The `request_options` form covers only the call that carries it. With neither one set, a non-streaming request to the Claude API times out after 10 minutes.

```ruby
# All requests on this client: 20 seconds
anthropic = Anthropic::Client.new(timeout: 20)

# This request only: 5 seconds
anthropic.messages.create(
  max_tokens: 1024,
  messages: [{role: "user", content: "Name three prime numbers."}],
  model: :"claude-opus-5-6",
  request_options: {timeout: 5}
)
```